**Reporting a general Claude.ai problem**

A problem with Claude.ai that has nothing to do with MCP, the Model Context Protocol, should be taken to support.anthropic.com. This direction comes from the GitHub repository that handles bug reports, feature requests and technical updates for MCP integration in Claude.ai. That repository, anthropics/claude-ai-mcp, names general non-MCP issues as one of the subjects outside its scope.